`anthropic-workspace-id` holds the ID of the workspace in which a Claude API request runs, as in this example value:

```http
anthropic-workspace-id: wrkspc_01AbCdEfGhJkLmNpQrStUvWx
```

The header is required when the credential is a Developer API key scoped to the organization. Anthropic's client SDKs send the authentication, version and content-type headers on their own, but with that kind of key the developer has to pass `anthropic-workspace-id`.